**How to receive the Zoom RTMS started webhook**

An app that consumes Zoom RTMS media streams learns of a new stream through a webhook. The Zoom plugin for Claude, a partner-built plugin in anthropics/knowledge-work-plugins, shows how to handle it.

**Listen for three event names.** Zoom names the event after the product: Meetings produce `meeting.rtms_started`, Webinars produce `webinar.rtms_started`, and Video SDK sessions produce `session.rtms_started`.

**Acknowledge first.** Send HTTP 200 immediately, ahead of any processing. A slow response makes Zoom retry the webhook. The retry leads to a second connection, and that second connection kicks out the first.

```javascript
const RTMS_EVENTS = ['meeting.rtms_started', 'webinar.rtms_started', 'session.rtms_started'];

app.post('/webhook', (req, res) => {
  res.status(200).send();  // FIRST!

  const { event, payload } = req.body;
  if (RTMS_EVENTS.includes(event)) {
    handleRTMSStarted(payload);
  }
});
```

**Read the connection details.** For meetings and webinars, the payload carries `account_id`, and its nested `object` holds six fields: `meeting_id`, `meeting_uuid`, `host_id`, `rtms_stream_id`, `server_urls` and `signature`. The `server_urls` value is a `wss://` address. A meeting webhook looks like this:

```json
{
  "event": "meeting.rtms_started",
  "payload": {
    "account_id": "abc123",
    "object": {
      "meeting_id": "123456789",
      "meeting_uuid": "AbC123...",
      "host_id": "user123",
      "rtms_stream_id": "stream123==",
      "server_urls": "wss://rtms-sjc1.zoom.us/...",
      "signature": "pre_computed_signature"
    }
  }
}
```

The sample webinar webhook has the same fields and differs only in its `event` value.